Claude Cowork's built-in browser is part of the Claude Desktop app and works without the Claude in Chrome extension. On Enterprise plans it is on by default, and it is managed from Organization settings > Capabilities (claude.ai/admin-settings/capabilities). An organization can choose any combination: Claude in Chrome alone, the built-in browser alone, both of them, or neither.